Reading an IP allowlist is open to three scopes on a Claude Enterprise key, while replacing it is open to just one. For a tool that views the list and nothing more, the matching scope is `read:ip_allowlist`. A tool that views the list along with other organization data fits `read:org_audit`. Neither can overwrite the ranges. An Enterprise Admin API key that has to submit a new list through the beta Claude Admin API, and read the current one beforehand, gets both abilities from `write:ip_allowlist`.